**`supersedes_rfq`**

`supersedes_rfq` is an optional header field, a string or null, on the intake form of Anthropic's claude-for-manufacturing plugin. It is set when an RFQ revises an earlier one, and it links the two rather than duplicating the inquiry. The intake form contract gives the reason: a revised RFQ that creates a second inquiry is how a plant ends up quoting the same job twice against different requirements.